**Go or no-go checklist: launch day for Claude Fable 5.2**

Answer each question before moving Claude API traffic from Claude Fable 5.1 to Claude Fable 5.2.

1. **Is the model choice backed by evals?** The starting point for most workloads is the latest Claude Opus model. Go if a Claude Opus model at higher effort still failed your requirements.

2. **Who builds the requests?** The prefix check tests whether anything before a thinking block (stored model reasoning) changed after it was produced. Nothing changes if Claude Code, claude.ai, Claude Managed Agents or the Claude Agent SDK does the building. Your own code that alters the system prompt, tools or history is a no-go until tested, and the same applies when leaving Claude Mythos 5.1.

3. **Is the stopgap tracked?** Sending the `thinking-binding-controls-2026-08-01` beta header with `thinking.block_binding.prefix_mismatch_behavior` set to `"drop_block"` avoids the prefix check's 400 error by dropping the affected blocks. Dropped blocks can raise output tokens, so go only with a fix for the underlying edit scheduled.

4. **Does any request declare `computer_20251124`?** Claude Fable 5.2 returns an error for this earlier computer use tool everywhere except Amazon Bedrock.

5. **Is the advisor tool (beta) in use?** It pairs an executor model with an advisor model, and a Claude Fable 5.2 executor requires Claude Fable 5.2 or Claude Mythos 5.2 as the advisor.

6. **Does the team know what reverting costs?** Live conversations keep their reasoning on the way to Claude Fable 5.2. Sent back to Claude Fable 5.1, they lose the reasoning that Claude Fable 5.2 added, because the older model can't read those thinking blocks, and no error signals the loss.